**Q: Our sync job was adding values to a project tag key just fine, then started failing with `too_many_listed_tag_values`. How do we get unstuck?**

That tag key's list is full. The Add Project Tag Value endpoint of the Claude Admin API returns `too_many_listed_tag_values` with HTTP `400` when the key already holds the maximum number of active values. An active value is one that hasn't been archived, which shows as `archived_at` being `null`.

To make room, archive values in claude.ai's settings first, and then send the request again. The endpoint is part of the project tags beta for eligible Claude Enterprise organizations, and each request needs `anthropic-beta: ce-project-tags-2026-10-09`.